Starting simple and adding detail only when needed, an interactive Claude Code slash command can open with one AskUserQuestion prompt, "How would you like to set up?" under the header "Setup type", and branch on whether the user picks Quick, Custom or Guided:

```markdown
If "Quick":
  Apply defaults, minimal questions

If "Custom":
  Ask all available configuration questions

If "Guided":
  Ask questions with extra explanation
  Provide recommendations along the way
```

AskUserQuestion is the tool that shows users questions with selectable options. The `interactive-commands.md` reference in the plugin-dev plugin's command-development skill (anthropics/claude-plugins-official) calls this approach Progressive Disclosure.